**Turning a Claude response into executed desktop actions in Python**

To run what a response asks for under the Claude API's computer use toolset (`computer_toolset_20260801`), take its blocks in the order they arrive and keep only those whose `type` is `"tool_use"` and whose `toolset_name` is `"computer"`. Hand `block.name` and `block.input` to your dispatcher, called `handle_computer_action` here, and link its output to `block.id`. The dictionary you produce is a `ToolResultBlockParam`. Failure handling is left out of this short version.

```python
tool_results: list[ToolResultBlockParam] = []
for block in response.content:
    if block.type != "tool_use" or block.toolset_name != "computer":
        continue
    tool_results.append({
        "type": "tool_result",
        "tool_use_id": block.id,
        "toolset_name": "computer",
        "content": handle_computer_action(block.name, block.input),
    })
```